**Q: TypeScript is complaining about the Zoom UI Toolkit stylesheet import in my Next.js component. The CSS has to be imported inside that component, doesn't it?**

A: It does not. The Zoom plugin's `ui-toolkit/web` skill imports the Zoom Video SDK UI Toolkit's CSS inline in its example component, but it offers two fixes if TypeScript objects. One is to configure the app to allow CSS imports, for example with a global declaration:

```typescript
declare module "*.css";
```

The other is to move the import out of the component and into a global entrypoint, such as the Next.js layout or `_app`. The stylesheet path in the skill's example is `@zoom/videosdk-ui-toolkit/dist/videosdk-zoom-ui-toolkit.css`.